Planning a dashboard that shows which topics field technicians raise with Claude, an analyst at an elevator maintenance company assumes she must write a loop that keeps asking Anthropic for new transcripts.

She has two routes on Claude Platform. One is that loop: polling the Compliance API, where her code starts each exchange. The other is Inference hooks, a feature limited to Claude Enterprise organizations, in which Anthropic calls an HTTPS service that she hosts, the AI security server. This route is push-based. Anthropic sends each frame, a signed `POST` carrying the conversation transcript, in real time.

To use it purely for capture, her server returns `{"action": "allow"}` unconditionally and persists each frame after responding. Pushing has a cost that she should plan for: every governed request waits on her server's round trip, and if sustained failures trip the circuit breaker, Anthropic stops contacting the server.